When an application has to classify large numbers of inputs, route requests to the right handler, or extract data from text, and each response has to come back quickly, the Claude model designed for the job is Claude Haiku 5.5. The same model suits subagent tasks. What these uses have in common is heavy request volume and latency sensitivity, the two conditions that Anthropic built Claude Haiku 5.5 around.